An attempt that fails on the Claude API still costs money, so the model with the cheaper tokens is not automatically the cheaper way to get work done. To find out which Claude model costs least, run each option against your own requests, counting among them a more capable model with its effort turned down, and work out what each success cost. That figure, cost per completed task, is the basis for comparison instead of price per token.